**How a LetsFG flight search starts**

LetsFG is a Claude marketplace plugin for booking flights and hotels. To look for a flight, the user asks Claude in plain words. LetsFG says that it then searches every airline in the world, low-cost carriers included, along with the major booking sites and travel agencies. This search is the first of five steps that its listing describes for flights.